How Claude takes part in a Slack channel, whether `automatic`, `mention_only`, `always_awake` or `thread`, is a Claude Tag setting that belongs to channels alone. A workspace cannot be given one: sending a value in a workspace update gets the update refused, and sending null leaves everything unchanged. The attribute is `reply_mode`, listed under `settings` in the schema of `anthropic_beta_claude_tag_slack_workspace` in the Anthropic Terraform provider.